"Save report" and "Expand search" are the third and fourth next steps listed in the `discover-brand` skill of Tribe AI's Brand Voice plugin for Claude Cowork. "Save report" stores the discovery report, the output of the search for brand materials, either to Notion or as a local file. "Expand search" is for cases where coverage is low, and it searches additional platforms or searches deeper.